With `limit=20` as its argument, `client.messages.batches.list` in the Anthropic Python SDK can drive a `for` loop that prints each Claude Message Batch's `id` and `processing_status`. Message Batches are groups of Messages API requests processed asynchronously. The loop does not end when the first page runs out; iteration auto-paginates and continues through all batches.

```python
import anthropic

client = anthropic.Anthropic()

for batch in client.messages.batches.list(limit=20):
    print(batch.id, batch.processing_status)
```